An escape-room owner who agreed to try a puzzle-design tool early has used $50 USD through it and asks how to allow $100. The tool's OAuth app isn't live yet, and requests charged to her organization now return 402 `linked_organization_spend_limit_reached`.

The developer has to tell her that the higher figure can't be set. With linked billing, the Claude Platform OAuth beta feature that bills Claude API usage to a customer, a spend cap can't go above $50 USD while the app isn't live. The usual advice for this code, raising the app's cap under Linked platforms in the Claude Console, has no room left at that amount.

A refusal at $50 USD lasts until the next month begins, measured in UTC. Resending the same request before then doesn't help, so the tool should show her that date.